**Once a pull request is open, does Anthropic have anything that checks it or helps get it merged? We're on GitHub with a Team plan.**

Two features on Anthropic's Claude Code product page fit that stage. Code Review checks pull requests for bugs. Claude Ship, which is labeled beta, helps get pull requests ready to merge. Both are described for Team and Enterprise plans using GitHub, so a Team plan on GitHub meets the stated conditions. Note that the wording names GitHub specifically for these two features, whereas Claude Code's work of reading issues, writing code, running tests and opening pull requests is described for both GitHub and GitLab.